**Limits of skill stacking in Claude Code**

Skill stacking, which is typing several `/skill-name` commands at the start of one message at the Claude Code terminal prompt, has a cap: Claude Code expands the first skill plus up to five more stacked after it. Expansion also halts at the first token that isn't an inline user-invocable skill. That token, along with whatever follows it, is passed as the argument text to every skill that was expanded. The Agent SDK and `claude -p` don't stack at all and load only the first skill.